**Declaring plugin entries inline in Claude Code's settings.json**

Plugin entries can be written directly inside `settings.json`, a capability that Claude Code gained on March 19, 2026 with release 2.1.80. Someone who wants the list of plugins to live in the settings file itself uses the plugin marketplace source whose value is `settings`, written as `source: 'settings'`.